Stage managers at a community theater speak lighting cues to an assistant, and Claude turns them into calls to a function that sets the dimmers. The developer supplied an exact schema for the arguments and wonders how to notice the odd reply that doesn't fit it.

On the Claude Messages API, a response made with structured outputs or strict tool use might, in rare cases, not match the schema. Models later than Claude 5.5 can flag this through `stop_reason`, the field that says why generation ended, with the value `schema_enforcement_failed`. The right reaction is to discard the whole response and run none of its tool calls, so no dimmer moves.

```python
def should_discard(response):
    return response.stop_reason == "schema_enforcement_failed"
```

This Python check belongs before any code that executes tools or reads the structured result.